**Before reusing a response `id`, find out which model answered**

Each turn of a Claude API message thread (beta) normally points at the previous response's `id`. That breaks when server-side fallback is on and a backup model supplied the reply: the text arrives as usual, but since a thread is tied to a single model, the API never saves the turn and there is nothing to continue from. To detect this case, search `usage.iterations` for a `fallback_message` entry. If you stream, wait for the last `message_delta` event and read it there.